**Q: The "Anthropic API fundamentals" course in anthropics/courses includes streaming and vision, not just basic requests, right?**

Yes. Both topics have their own notebook. The "Anthropic API fundamentals" course in Anthropic's anthropics/courses GitHub repository has six notebook tutorials, listed in this order:

1. Getting an API key and making simple requests
2. Working with the messages format
3. Comparing capabilities and performance of the Claude model family
4. Understanding model parameters
5. Working with streaming responses
6. Vision prompting

Simple requests are only the first tutorial, while streaming responses and vision prompting are the last two. The three in between deal with the messages format, a comparison of the Claude model family, and model parameters. Together the six cover the essentials of working with Claude models and the Anthropic SDK.